**AWS Ops Agent and AWS Security Agent Compared**

The AWS Agents for DevSecOps plugin for Claude Code is powered by two agents, and its marketplace listing gives each a distinct set of duties.

| Duty | AWS Ops Agent | AWS Security Agent |
|---|---|---|
| Work on code | Release readiness review of code changes | Automated code security scanning |
| Testing | Automated release testing of web and API based applications | Penetration testing |
| Handling problems | Operational incident response | Vulnerability remediation |
| Other duties | Topology exploration and telemetry queries | None further listed |

Both agents examine code, each with its own aim. AWS Ops Agent looks at code changes to review whether they are ready for release. AWS Security Agent scans code automatically for security purposes.

Testing splits the same way. Release testing of web and API based applications belongs to AWS Ops Agent, while penetration testing belongs to AWS Security Agent.

Telemetry queries appear among the duties of AWS Ops Agent. The listing names five tools that those queries run across: Grafana, Datadog, Splunk, New Relic and CloudWatch.

On the security side, the plugin as a whole is described as able to do three things from conversational prompts. It can scan source code for vulnerabilities, it can run penetration tests against live endpoints, and it can apply auto-generated fixes. These line up with the scanning, penetration testing and remediation that the listing assigns to AWS Security Agent.